**Mid-conversation system messages as standing consent**

A mid-conversation system message, meaning a `role: "system"` entry inserted into `messages` partway through a Claude Messages API conversation, can turn on a session-level mode. The message grants ongoing consent to an expensive capability, for example launching multiagent workflows automatically. The application then sends a brief refresher every several turns while the mode stays active, and an exit notice once it is switched off. Use a supported model, such as Claude Opus 5.6.